An engineer at a financial-reporting tool has accepted the terms and cleared ineligible traffic from an AWS account. She now wants to know whether Anthropic has approved the account, and how to enroll it so that eligible customers' Claude requests on Amazon Bedrock go unstored.

Opting in to zero data retention (ZDR) for end customers takes two AWS CLI commands. The first should show the status `eligible`:

```bash
aws bedrock get-trusted-access-program \
  --program-identifier anthropic-zdr-platform \
  --region us-east-1
```

The second opts in, and the status `enabled` means it took effect:

```bash
aws bedrock put-trusted-access-program-account-enrollment \
  --program-identifier anthropic-zdr-platform \
  --opt-in enabled \
  --region us-east-1
```

The Amazon Bedrock console offers the same step. On the **Trusted access programs** page, the card displays **Opt in** after approval. She clicks it, then clicks **Opt in** a second time to confirm. When the button is missing, the CLI does the job.